Opening one specific transcript, for a given case, variant and rep, should not require searching through a hill-climbing report on a Claude-powered app. When the full viewer built `report.html`, a URL fragment selects the transcript tab and all three coordinates. The link does not apply to a report built any other way; there, a citation relies on the trace file path and the quoted lines. The deep link is written as:

```
report.html#tab=transcript&ex=<case_id>&cmp=<vN>&rrep=<k>
```